**From a sentence to a feature, fix, refactor or review**

A registration form that lacks input validation, an authentication module still built on callbacks, calculator functions with no unit tests and a README missing installation instructions are all jobs that can be handed over in a single sentence. The request "refactor the authentication module to use async/await instead of callbacks" is one example. Finished work can get a second look with "review my changes and suggest improvements". Claude Code accepts each of these natural-language descriptions at its terminal prompt.